Existing calls to `/v1/organizations/tunnels` did not break on June 22, 2026, because that Admin API surface was kept available for a migration window. Moving off it meant switching to the Claude API path `/v1/tunnels`, sending the header `anthropic-beta: mcp-tunnels-2026-06-22`, and using the WIF scope `workspace:manage_tunnels`. Both paths belonged to the management API of MCP tunnels, a feature in research preview.